Web pages that Claude opened in Chrome during a Claude Code session are not shut when you leave that session. Claude Code cleans up the session's tabs at that point only when all of them are blank new tabs. That is gentler than `/clear` in a local session, which normally closes open pages too. The all-empty rule covers two situations: quitting Claude Code, and switching sessions with a command like `/resume`.